A news publisher's admin dashboard lists the add-ons for its editorial Slack channels. It shows one that was deleted last month, plus an entry that doesn't look like an ID, and the developer suspects a bug.

Both are expected from Get Bundle Plugins in the Claude Tag API (beta, Claude Enterprise only). A Bundle groups instructions and access for Slack channels or workspaces, and this request returns everything in its plugin list at once, without pagination. It says nothing about whether a plugin loads. The list may include:

* Plugins hidden from members after being added
* Plugins that no longer load because they were deleted, withheld by content scanning, or hidden along with their marketplace
* Entries saved through claude.ai that aren't plugin IDs

All of these can be sent back unchanged in an update. The dashboard shouldn't label a listed plugin as working.